**Q: Our department has never written down a risk framework. My guess is we can't set up litigation-legal until we do. True?**

That's not required. The cold-start interview in Anthropic's litigation-legal plugin (the Litigation Counsel Plugin in anthropics/claude-for-legal), which builds your house practice profile, offers sensible defaults at each step. One example is a 3×3 severity-likelihood grid. Everything stays freeform-editable, so you can rewrite a default that doesn't fit your department. The README speaks to your situation directly: "If you don't have a written framework yet, this is the thing that forces the articulation." You run it with `/litigation-legal:cold-start-interview`.